**Does Claude work in Kenya and its neighbors? And which Congo is supported?**

Kenya is a supported location, and the Congo where Claude can be accessed is listed as Congo (Brazzaville). On the East African mainland, Claude is also available in Burundi, Djibouti, Rwanda, Tanzania and Uganda. The Indian Ocean island countries of Comoros, Madagascar, Mauritius and Seychelles are supported too. In Central Africa, besides Congo (Brazzaville), you can access Claude from Cameroon, Chad, Equatorial Guinea, Gabon, and São Tomé and Príncipe. For any other neighbor of Kenya, check whether it is named in the Claude Help Center article "Where can I access Claude?".